"Three late invoices" tells Tomás, who runs an electrical contracting firm, very little. He needs to know which invoices are late so he can pick up the phone.

The business-pulse skill in Anthropic's Small Business plugin handles this with what its thresholds file calls the overdue threshold: any single invoice past due by more than 30 days "gets named explicitly in the pulse — not just counted." The pulse is the skill's status report on the business.

So if one of Tomás's invoices is 34 days past due, it appears in the report by name instead of disappearing into a total. An invoice that is 20 days late has not crossed the line, and this rule does not require naming it. The rule sits beside the accounts receivable aging colors in the Cash & Finance part of thresholds.md.